Grace directs a diabetes prevention nonprofit. Her results are good, yet they sit in a spreadsheet that trustees squint at, donors ignore and funders cannot easily judge.

Claude can turn that spreadsheet into a visualization suite, meaning a set of files such as a multi-sheet Excel dashboard and a PowerPoint presentation. The suite brings out the impact stories already in the data, in formats that serve three groups: board members can understand them at a glance, donors find them inspiring, and funders see them as evidence of the organization's capacity.

To produce it, Grace enables code execution and file creation in settings, uploads her data as an XLSX or CSV file, and describes her audience and key questions. She then downloads and opens the files, because previews in chat show basic structure but miss details like working formulas and conditional formatting.